A design school has a studio of twenty iMacs that different instructors and staff log into throughout the day. Greta, the administrator, keeps being called over to enter her password because whoever is sitting at a machine cannot update the Claude app.

On shared Macs, updating should be taken out of users' hands. Claude Desktop for macOS updates automatically by default, but a copy in the system folder `/Applications` can only be updated by users with administrator access and write permissions to `/Applications`, `Claude.app` and all contained files.

The recommended setup for shared machines has two parts. Greta disables auto-updates via enterprise policies, and she manages updates centrally through her mobile device management (MDM) solution, such as Jamf, Kandji or Microsoft Intune. Central deployment of Claude Desktop is available to administrators on Team or Enterprise plans.